**Letting a proxy read and modify Claude API sampling requests**

For a proxy to add credentials to the sampling requests that Claude Code or the Agent SDK sends to the Claude API, it has to be able to see and change them. A simple setting delivers those requests to the proxy as plaintext HTTP, and the proxy forwards them to the real API afterward. Its limit is scope: nothing other than sampling API requests is redirected. The setting is the `ANTHROPIC_BASE_URL` environment variable, shown here for a proxy on local port 8080:

```bash
export ANTHROPIC_BASE_URL="http://localhost:8080"
```